After changing his surname, Devin set up a new email address and went looking through his Claude settings for a field where he could type it in. He found none, because a Claude account's email address can't be changed at this time.

The route that works is a new Claude account under the new address, with the old one wound down in three steps:

1. Cancel the paid plan, if he has Pro or Max, under Settings > Billing.
2. Ask the Support team to unlink his phone number from the old account, if he wants to verify the new account with that same number.
3. Delete the old account under Settings > Account.

Deletion is permanent and ends access to saved chats, so Devin should export his data beforehand if he wants to keep it.